**Q: My understanding is that Anthropic's forward deployed engineers don't finish discovery and then hand off to design, but run the two together. Is that correct?**

Yes. In "How Anthropic's engineers turn ideas into AI agents," the forward deployed engineering (FDE) team groups them into one phase, Phase 2: Discover and design, and runs them together because each sharpens the other. The phase begins once a use case has passed prioritization, and it contains four of the playbook's 13 steps:

- 02 Discover the use case
- 03 Design the agent architecture
- 04 Design the agent platform
- 05 Design the acceptance criteria

Building the prototype comes afterward, in Phase 3.